**Q: The Python MCP client tutorial had me write a .env file. Do I do that for Kotlin too, and where does the key come from?**

The Kotlin track of the Model Context Protocol (MCP) "Build an MCP client" tutorial handles this differently: it sets the key as an environment variable in your shell, with no `.env` file. First get an Anthropic API key from the Claude Console, which the client needs in order to call Claude. Then export it, substituting your real key for the placeholder:

```bash
export ANTHROPIC_API_KEY='your-anthropic-api-key-here'
```

The variable name is `ANTHROPIC_API_KEY`, the same name that the Python track stores in its `.env` file. One warning applies in both languages: keep your `ANTHROPIC_API_KEY` secure.